**Q: What text do users see when they approve a Claude sign-in to my product, and what else does the new-app form want?**

They see the **App name** that you enter. Click **Create** on the OAuth apps page in the Claude Console to open the form, which takes four values:

* **App name:** shown to users when they approve a sign-in.
* **What the app can do:** only **Sign in with Claude for individuals**.
* **Authentication mode:** the client type, confidential or public.
* **Redirect URI:** the address that the browser returns to after sign-in, either in your product or on your connector's authorization server.

Signing in with Claude is a Beta Service, so behavior can change during the beta.